An architecture firm's project-archive server answers only over HTTPS, with a certificate signed by the firm's in-house authority. A developer points Claude's connection at its `https://` address and wonders how the certificate gets verified.

In the MCP tunnel stack for Claude Enterprise, the component that connects to MCP servers is `mcp-proxy`, and any `https://` route needs one of two settings:

* `upstream.tls.include_system_cas: true` makes the proxy trust public certificate authorities (CAs) and any CA added to the image. The default is `false`.
* `upstream.tls.ca_file` has no default and holds the path of a CA bundle, which must be mounted in the proxy's container.

For the firm's in-house CA, the developer can mount a bundle and set `ca_file` to its path. A server with a publicly signed certificate needs only this:

```yaml
upstream:
  tls:
    include_system_cas: true
```